**Does a data retention exemption follow the person or the account? I'm asking because of third-party tools.**

For the Cyber Verification Program, having your own staff at the keyboard doesn't bring a third-party tool's requests under your exemption. At this time, a data retention exemption (Anthropic's authorization to use Claude Fable or Claude Mythos models under Legacy ZDR) doesn't cover requests that a third-party product sends from its vendor's account.

Say an engineer on your security team works in a coding tool that another company sells, and the tool calls Claude from that company's account. Those requests fall outside your exemption as far as the program is concerned, even though the engineer works for you.